# Code review: fetching a work item on Claude Platform on AWS

A teammate submitted a shell command that reads one work item from a self-hosted environment through the beta Get Work Item endpoint. The team runs on Claude Platform on AWS.

```bash
curl https://api.anthropic.com/v1/environments/$ENVIRONMENT_ID/work/$WORK_ID \
    -H 'anthropic-version: 2026-10-21' \
    -H 'anthropic-beta: managed-agents-2026-04-01' \
    -H "Authorization: Bearer $ANTHROPIC_API_KEY"
```

**Host.** This is the direct Claude API address. On AWS the request goes to `aws-external-anthropic.$AWS_REGION.api.aws`.

**Authentication.** Remove the bearer API key, since this platform uses AWS credentials. Sign with `--aws-sigv4`, pass the access key ID and secret access key through `--user`, and put the session token in `x-amz-security-token`.

**Headers.** Keep the version and beta values as written. The endpoint accepts three optional headers, namely `anthropic-version`, `anthropic-beta` (an array of AnthropicBeta values) and `anthropic-workspace-id`. Anthropic's AWS example sends the third as well, so add it with `$ANTHROPIC_AWS_WORKSPACE_ID`.

Suggested replacement:

```bash
curl https://aws-external-anthropic.$AWS_REGION.api.aws/v1/environments/$ENVIRONMENT_ID/work/$WORK_ID \
    -H 'anthropic-version: 2026-10-21' \
    -H 'anthropic-beta: managed-agents-2026-04-01' \
    --aws-sigv4 "aws:amz:$AWS_REGION:aws-external-anthropic" \
    --user "$AWS_ACCESS_KEY_ID:$AWS_SECRET_ACCESS_KEY" \
    -H "x-amz-security-token: $AWS_SESSION_TOKEN" \
    -H "anthropic-workspace-id: $ANTHROPIC_AWS_WORKSPACE_ID"
```

**Handling the result.** A successful call yields a `BetaSelfHostedWork` object, the resource that stands for one unit of work in a self-hosted environment. Whatever consumes the output should not assume success. An HTTP 400 response may hold `claude_code_key_creator_not_member` or `organization_on_hold` in `error.details.error_code`, and the general HTTP errors that apply to every method are possible too.